**Our assertion callback and token endpoint use certificates from an internal CA. How do I get a self-hosted Claude Managed Agents server to trust them?**

Each endpoint has its own setting under the `oauth_exchange` credential supplier for a model gateway. Both take the path of a PEM file with the certificate authorities that the server trusts.

`inference.credentials.assertion.auth.ca_file` covers the callback that returns the signed assertion. `inference.credentials.exchange.ca_file` covers the OAuth token endpoint. The nesting differs: the first sits under `auth`, and the second sits directly under `exchange`. These paths are examples:

```yaml
inference:
  credentials:
    assertion:
      auth:
        ca_file: /etc/cma/callback-ca.pem
    exchange:
      ca_file: /etc/cma/token-ca.pem
```

Neither setting has a default value.